# Code Review: Logging Priority Tier Use in Python

The team has an existing Priority Tier commitment for Claude Opus 4.8 on the Claude API. Priority Tier is a legacy tier whose requests are prioritized over all others. The submitted Python SDK code:

```python
import anthropic

client = anthropic.Anthropic()

message = client.messages.create(
    model="claude-opus-4-8",
    max_tokens=1024,
    messages=[{"role": "user", "content": "Hello, Claude!"}],
    service_tier="auto",
)
print("priority")
```

**Comment 1: the log line is hard-coded.** `"auto"` can fall back from Priority Tier to other capacity. Replace the last line with the assigned tier:

```python
print(message.usage.service_tier)
```

That field sits in `usage` beside `input_tokens`, `cache_creation_input_tokens`, `cache_read_input_tokens` and `output_tokens`.

**Comment 2: eligibility is a separate signal.** An `"auto"` request to a model with a commitment returns six headers: `anthropic-priority-input-tokens-limit`, `anthropic-priority-input-tokens-remaining`, `anthropic-priority-input-tokens-reset`, `anthropic-priority-output-tokens-limit`, `anthropic-priority-output-tokens-remaining` and `anthropic-priority-output-tokens-reset`. The reset headers hold timestamps such as `2025-01-12T23:11:59Z`. Seeing these headers means the request was eligible, including when it exceeded the Priority Tier limit.

**Comment 3: check the model before changing it.** `claude-opus-4-8` supports service tiers. The other supported models are `claude-fable-5`, `claude-opus-4-7`, `claude-opus-4-6`, `claude-opus-4-5-20251101`, `claude-sonnet-4-6` and `claude-haiku-4-5-20251001`. A commitment covers a specific model version, so support alone does not give a model Priority Tier capacity.